When an older Anthropic Sandbox Runtime (srt) release on Windows declines to start its sandbox and advises re-running the install, the advice needs care. Followed with the older release, it amounts to a downgrade. The refusal is deliberate: a newer release on that machine keeps write grants on project directories between sessions, and those grants were not made for the older release's token. The condition that triggers this behaviour is that `windows-install` has been re-run at setup version 3.